To slim down follow-up requests, the developer of a warehouse restocking planner wants to drop the tool definitions after the first call. Claude has already seen them and written its script, the reasoning goes, so resending them looks wasteful.

Programmatic tool calling on the Claude API, where Claude's code calls your tools from a code execution container, needs them again. The continuation that delivers a tool result should carry the same `tools` array as the original request, for two reasons. The paused code can resume only if the code execution tool (version `code_execution_20260120` or later) is still listed. Also, whatever definitions you send on this request are the ones available to Claude and its running code for the remainder of the turn. In Python, define the list once and reuse it:

```python
response = client.messages.create(
    model="claude-opus-5-6",
    max_tokens=4096,
    container="container_xyz789",  # id from the paused response
    messages=messages,  # history plus the tool result
    tools=tools,        # the list used on the first request
)
```